Claude Tag needs a data warehouse connection on the Slack channel before it can chart warehouse metrics there. A data warehouse is the database where analytics tables live, and BigQuery and Snowflake are examples. The connection is required because it runs the queries behind each chart. Charts that Claude Tag builds from Slack channel history alone are the exception, since those need no connection.